`singlestore-cloud-deploy` is a skill in the SingleStore plugin for Claude Code. Its description says to use it when a user wants to deploy SingleStore to the cloud, go to production, use SingleStore Helios, host a managed SingleStore service, create a Helios cluster, or migrate from a local SingleStore. It is one of three skills in the plugin, which SingleStore made.